**`CLAUDE_CODE_GLOB_HIDDEN`**

`CLAUDE_CODE_GLOB_HIDDEN` decides whether dotfiles, files whose names begin with a dot, appear in results when Claude invokes the Glob tool, the Claude Code tool that returns files matching a pattern. Dotfiles are included by default, and the value `false` excludes them. The variable's reach ends at Glob: `@` file autocomplete, `ls`, Grep and Read behave the same whether or not it is set.

```bash
export CLAUDE_CODE_GLOB_HIDDEN=false
claude
```